**Maintenance memo: inventory of our calls to the Claude Enterprise Analytics API**

*Context.* A nightly job at a Claude Enterprise organization calls several endpoints under `https://api.anthropic.com/v1/organizations/analytics/`. Each cURL request passes an Analytics API key, created in claude.ai, in the `x-api-key` header and includes the `anthropic-version` header. The team asked which calls need attention.

*Legacy endpoints.* Four endpoints under that path, the cost and usage reports, are legacy:

- `usage_report`
- `cost_report`
- `user_usage_report`
- `user_cost_report`

All four remain supported, so the job's existing calls to them keep working. New integrations should be built on the Usage and Cost Analytics API instead.

*Endpoints that are current.* The legacy label stops at those four. The other Claude Enterprise Analytics API endpoints are not legacy, so the job's engagement and adoption calls can stay where they are.

*Where the planned spend report goes.* The report is a new integration and needs token usage and cost data rather than product analytics, which makes the Usage and Cost Analytics API the right home for it. That API serves Claude Enterprise organizations as well as Claude Console organizations.

*A caveat on reading the current numbers.* The cost and usage endpoints of the Claude Enterprise Analytics API show per-user and organization-level token usage and cost over time, and they apply to usage-based Enterprise plans. For a seat-based Enterprise plan, they reflect usage credits only, and any report built on them should be labeled that way. Engagement and adoption data carries no such condition and is available on all Enterprise plans.